Most alerts in a traditional security workflow prove benign, yet a fired detection still sets off hours of manual investigation. Someone has to paste IP addresses into threat intelligence tools, pull cloud logs and cross-reference systems that are not connected to one another. That account of the manual burden comes from Anthropic's case study on Artemis, the cybersecurity startup whose AI-native protection platform is built on Claude.